If your organization's budget can't pay for a review, Code Review in Claude Code doesn't run it. Claude explains this in a comment on the pull request, and reading the exact wording reveals which budget problem caused the skip. You can recognize the comment by its opening words, "⚠️ Code review skipped". A **Code review declined** check run accompanies it only in some cases.